**Does deleting a user profile on Claude Platform cut off inference for that ID immediately? I was hoping to use it as a kill switch.**

No, the cutoff isn't immediate. After the delete, the user profile endpoints return a `404` for that `uprof_` ID, but inference requests carrying the deleted ID can still succeed for up to about 10 minutes. Once that window passes, the platforms that check the ID on every request reject such requests with a `400`.

That rejection applies only to platforms that perform the per-request check, so don't count on an error to stop the traffic. On every platform, change your application so it no longer sends the deleted ID. Remember too that a delete is permanent.